**Skeleton of a TypeScript weather tool**

For Claude to look up a temperature by coordinates in a TypeScript Claude Agent SDK application, you need two described number fields, an async function returning a text block, and a server to hold the tool. Zod's `z` declares the fields, `tool()` ties the parts together, and `createSdkMcpServer` produces the server named `weather`. Replace `"..."` with your result text, and pass the server to `query` to run the tool.

```typescript
import { tool, createSdkMcpServer } from "@anthropic-ai/claude-agent-sdk";
import { z } from "zod";

const getTemperature = tool("get_temperature", "Get the current temperature at a location",
  { latitude: z.number().describe("Latitude coordinate"),
    longitude: z.number().describe("Longitude coordinate") },
  async (args) => ({ content: [{ type: "text", text: "..." }] }));

const weatherServer = createSdkMcpServer({ name: "weather", version: "1.0.0", tools: [getTemperature] });
```